Users of a travel-planning chatbot occasionally report odd itineraries, and the developer cannot tell what was asked or answered. Her workaround has been print statements scattered around each call to Claude on Amazon Bedrock's `bedrock-runtime` endpoint.

Bedrock has a service for this, called invocation logging. It allows her to log the prompts (what the app sent) and the completions (what Claude returned) associated with her usage, so both sides of an exchange can be reviewed later. She uses it by turning the service on in Bedrock; the details are in the AWS Bedrock user guide at `https://docs.aws.amazon.com/bedrock/latest/userguide/model-invocation-logging.html`.

Enabling invocation logging does not give AWS any access to her content, and it does not give Anthropic any access either.